**Troubleshooting: Messages API returns 400 `cmek_key_disabled`**

**Applies to:** Claude Messages API requests in a workspace that uses customer-managed encryption keys (CMEK), where the key is held in your key management service (KMS).

**Symptom.** Requests return a 400 error with the code `cmek_key_disabled`.

**Cause.** The key that the workspace uses has been disabled, and the Messages API returns this error for as long as it stays disabled.

**Why the errors started later than the change.** Disabling a key, or revoking Anthropic's access to it, can take up to 1 hour to apply. Requests in flight during that hour might still succeed, and failures follow afterward. When you compare error timestamps with changes to the key, look back across the preceding hour. Within about an hour of the key being disabled, Anthropic can no longer decrypt the data it protects.

**Fix.** Re-enable the key in your KMS. If Anthropic's access was also removed, restore it. Access to the protected data then returns.

**What the fix does not restore.**

1. Requests that failed while the key was disabled are not retried. Send again any that you still need.
2. Retention periods kept running. Disabling the key does not pause them.

**Finding out sooner.** On the Claude API, an organization with organization webhooks, a beta feature, can get an event after someone disables a key or removes Anthropic's access. A second event can arrive when the key works again. Certain cases produce no event, so the absence of one does not confirm that the key is healthy.